**What does `requires_action` mean on an idle session?**

My Claude Managed Agents session stopped, and its `session.status_idle` event shows `requires_action`. I took that for an error and was about to start over. Is it broken?

**Answer:** That value means the session is waiting on you. In Claude Managed Agents (beta), a `session.status_idle` event carries a `stop_reason`, and when `stop_reason.type` equals `requires_action`, the next move is yours.

You don't have to guess what it wants. `stop_reason.event_ids` lists the events that the session is waiting on. Look up those events and answer the tool calls that paused the session instead of starting over.

Sessions go idle for other reasons too, so check `stop_reason.type` each time.